The "I Can't Imagine" Test is Intuition Pump #3, one of the research-ideation prompts in the scientific-problem-selection skill of Anthropic's Bio-Research plugin. The scientist fills in the blank in this sentence: "I can't imagine a future in which we don't have ____, but it doesn't exist yet." Four examples accompany it: designing highly efficient enzymes as other proteins are designed, delivering genome editing payloads to any cell type in vivo, 3D tomographic imaging of live cells at molecular resolution, and proteome-scale sequencing with the throughput of RNA-seq.